`model`, a required string in the advisor tool definition, takes the ID of the advisor model, the one that gives guidance to the executor model during a Claude Messages API request. It affects two things: advisor calls are billed at that model's rates, and the ID has to form a valid pair with the executor. The tool is in beta (header `advisor-tool-2026-03-01`). Claude Opus 5.6 is the advisor in this definition:

```json
{
  "type": "advisor_20260301",
  "name": "advisor",
  "model": "claude-opus-5-6"
}
```